Before approving Claude Cowork for a consulting firm, the operations director handed the administrator a short list. She wanted to know how to limit access by network address, how to keep spending in check for each group, and how to give instructions at the level of the whole organization.

Four Help Center articles cover the governance controls referenced for a Cowork rollout. "Restrict access with IP allowlisting" answers the question about network addresses. "Manage group spend limits" addresses spending by group. "Set organization instructions" deals with instructions for the organization. The fourth, "Enforce tenant restrictions," was not on her list but belongs to the same set of controls, so the administrator should review it too.

All four are linked from the reference list on Claude Academy's "Set up and govern Cowork" page.